A deployment budget is a spend cap carried by a scheduled deployment in Claude Managed Agents. The budget is copied onto each session that the deployment fires. Its update rules differ from those of a session budget: a deployment budget can be cleared and later re-added, whereas a budget removed from an individual session can never be put back.